Gareth, a finance partner at a software company, keeps a recurring calendar reminder to open the Claude usage page twice a day and compare spending against the caps his team set. When he was on leave, an analyst hit her cap and lost access before anyone noticed it was close.

Claude Enterprise has spend limit notifications for this purpose. A spend limit is a configured maximum for the whole organization or for a specific user, set in Organization settings > Usage by Owners, Primary Owners, or custom roles with the Billing permission set to "Can manage". The notifications are alerts that arrive when users or the organization approach the configured spending thresholds. Because usage stops once a limit is reached, an alert on the approach gives Gareth's team time to decide whether to raise the limit before someone is cut off.